Alternatives Considered, part 5 of the Rebalance Rationale Memo template in Anthropic's Claude for Financial Advisors plugin, includes only approaches the advisor actually weighed and set aside, along with the reason. The template's examples are a rebalance funded from new contributions, a partial rebalance to the band edge, and deferring to the next tax year, each only where the advisor considered it. Claude is told never to include an alternative the draft invented on the advisor's behalf, and to write "— advisor to complete" if nothing has been weighed yet.